**Q: Reviewing a teammate's rotation script for our Claude Enterprise MCP tunnel on Docker Compose. Why does it grab a container ID before scaling, and again after?**

The two IDs tell the clients apart. After the new connect token is stored in `data/connect-token`, these lines run in the deployment directory:

```bash
OLD=$(docker compose ps -aq tunnel-client)
docker compose up -d --no-deps --no-recreate --scale tunnel-client=2 tunnel-client
NEW=$(docker compose ps -aq tunnel-client | grep -v "$OLD")
```

`OLD` saves the existing tunnel client's container ID. The middle command adds a second tunnel client, which reads the new token. `NEW` is the ID that remains once `OLD` is filtered out. The next step checks the logs of `NEW` and removes `OLD`, so keep the same shell. The tunnel must be below its tunnel client limit.